**Q: At what point do credentials for my agent's MCP servers enter the picture in Go? And am I limited to a single credential store?**

They arrive when you create the session. In Claude Managed Agents, a vault is the object that holds credentials for MCP (Model Context Protocol) server URLs, and a session attaches one or more vaults. The Go field is `VaultIDs`, a string slice in `anthropic.BetaSessionNewParams`, which you send along with `Agent` and `EnvironmentID`:

```go
session, err := client.Beta.Sessions.New(ctx, anthropic.BetaSessionNewParams{
    Agent: anthropic.BetaSessionNewParamsAgentUnion{
        OfString: anthropic.String(agent.ID),
    },
    EnvironmentID: environment.ID,
    VaultIDs:      []string{vault.ID},
})
```

To attach several vaults, list more IDs in that slice. The agent itself declares only each server's name and URL, so the vaults you pass here should contain the credentials for those URLs.